**Giving Claude Sonnet 5 the ability to work on a computer**

To have Claude Sonnet 5 carry out tasks on a computer, an application needs the computer use capability, and this model offers more than one supported path to it. One path is a tool version, identified as `computer_20251124`. The other is a toolset, identified as `computer_toolset_20260801`. An integration that names either identifier is using a form of computer use that Claude Sonnet 5 supports.